Daniel writes automation scripts in Python. He has the ID of an earlier agent conversation and wants a side branch of it, with a cap on how long the branch runs and a way to find it again.

In the Python Claude Agent SDK, he forks the session by setting `resume` to the existing ID together with `fork_session=True`. The fork starts with a copy of the original history and gets a new ID, read from `message.session_id` on the `ResultMessage`:

```python
import asyncio
from claude_agent_sdk import query, ClaudeAgentOptions, ResultMessage

session_id = "..."  # ID of the earlier session


async def main():
    forked_id = None
    try:
        async for message in query(
            prompt="Outline a different design",
            options=ClaudeAgentOptions(
                resume=session_id,
                fork_session=True,
                max_turns=5,
            ),
        ):
            if isinstance(message, ResultMessage):
                forked_id = message.session_id
    except Exception as error:
        print(f"Session ended with an error: {error}")
    print(f"Forked session: {forked_id}")


asyncio.run(main())
```

The `try` block matters because a single-shot `query()` raises after yielding an error result.